Eddie AI's listing in the Claude marketplace states that new accounts get 500 free credits. It equates that amount to about two hours of imported footage. The offer is worded for new Eddie accounts, and the two-hour figure is given as an approximation. Eddie AI is the plugin in which a user uploads footage to Eddie and gives Claude the project link.